The `add-registry` command in the Claude Cookbooks repository fills the `categories` field of a `registry.yaml` entry from a list of 13 options: Agent Patterns, Claude Agent SDK, Cybersecurity, Evals, Fine-Tuning, Multimodal, Integrations, Observability, RAG & Retrieval, Responses, Skills, Thinking and Tools. Claude is instructed to select 1-2 of them, choosing those that best match the notebook's primary focus.